`event_start` is the first event of every Claude Managed Agents live preview, meaning the early view of an event that a stream connection gets after opting in with `event_deltas[]`. Its payload is a nested `event` object holding two fields, the `type` and the `id` of the event that is on its way:

```json
{"type": "event_start", "event": {"type": "agent.message", "id": "sevt_01abc..."}}
```

The outer `type` identifies the preview event itself, while `event.type` names what is being previewed. A connection emits at most one `event_start` for a given event ID.